Hana opens `/config` in Claude Code to change how many agents her orchestrated runs aim for, but the row she used last month has vanished. A colleague recently edited the project's settings.

She is looking for the size guideline for dynamic workflows, the scripts that coordinate many subagents. There are three ways to change it: pick a value for the Dynamic workflow size setting in `/config`, run `/config workflowSizeGuideline=small`, or set the `workflowSizeGuideline` key in any settings file:

```json
{
  "workflowSizeGuideline": "small"
}
```

A value in a settings file takes precedence over `/config`, and Claude Code hides the `/config` row while a settings file provides one. That explains the missing row, so Hana needs to edit the key in the settings file instead. The change takes effect on the next prompt.